**Q: I saw a claude.com piece about Datadog and a "universal machine tool" for Claude Code. What is it actually about?**

That is "How Datadog built a 'universal machine tool' for Claude Code," written by Michael Segner and dated July 21, 2026. It described how Datadog has an agent write specifications for a deterministic kernel, called Temper, instead of having the agent write application code directly. A specification here is a precise description of the intent and the problem domain. The Temper kernel reads that description, verifies it, and deploys the running system it describes. The phrase "universal machine tool" is how Sesh Nalla, Datadog's VP of engineering, characterizes what the company is attempting with Temper.